What happens to the pages Claude reads in a browser that your application operates? Anthropic keeps none of that content past standard API handling, and it performs none of the browser actions, which run on the client side. The Claude Platform feature in question, the browser use tool, qualifies for zero data retention (ZDR). Covered Models are subject to restrictions on that eligibility.